**I reviewed every tool on a third-party MCP server and trust them. Can I set `auto` as the toolset-wide default?**

Better to do it the other way around. For an MCP toolset in Claude Managed Agents (beta), put `always_ask` in `default_config` and set `auto` tool by tool in `configs`. Your review covers today's tools only. With the strict default, a tool the MCP server adds later, or any tool without its own policy, still waits for approval.

Tools that only read data get `auto`, meaning the server evaluates each call. Tools that change data also get `auto`, with one exception: use `always_ask` on a tool if you cannot undo its changes outside the sandbox. The field names are `defaultConfig` in Java and PHP, and `DefaultConfig` and `Configs` in C# and Go.